**The Features block of the claude-for-manufacturing geometry estimate**

The Features block in the claude-for-manufacturing plugin's geometry estimate contract holds one row per feature or patterned feature set. Six fields are required: `type` (face, pocket, through-bore, hole pattern, fillet, chamfer, slot, thread), the integer `count`, `dimension` with units as read, `tolerance_driver`, `reading_basis` and `source_ref`. The `source_ref` gives the view and zone on the drawing, or the note number. A feature with no `source_ref` is not permitted.